Deep into a long trip-planning chat, Samuel saw that Claude was "organizing its thoughts" and worried that the hotel preferences he gave at the start had been thrown away. That message is a sign of automatic context management, which runs on paid Claude plans (Pro, Max, Ultra, Team, Enterprise) when code execution is enabled. When a conversation nears the context window limit, the cap on tokens Claude can hold, Claude summarizes earlier messages to free space for new ones. Samuel's full chat history is preserved, so Claude can still reference it even after the earlier portions have been summarized. He does not need to retype his preferences because the message appeared; it shows up occasionally in long conversations. Conversations long enough to trigger this process do use more of his usage limit.